**Contact, item and user tools in the Zoho Books plugin**

The Zoho Books plugin in the Claude marketplace provides tools for contacts, items and users, grouped here in that order:

```
get_contact
list_contacts
delete_contact

get_item
create_item
delete_item

get_user
list_users
```

Contacts have three tools, items have three and users have two. The plugin connects MCP (Model Context Protocol) to Zoho Books for automated billing and finance workflows. Its listing warns that Anthropic does not control which tools developers make available.